**Who decides how many times to retry a plugin request?**

The retry ceiling is yours to set. When a call to the Claude Enterprise Plugins API meets what is usually a temporary failure, it returns `503`, and the client should back off between attempts and give up after a limit of its own choosing. Before any retry, check that repeating the call is safe. A marketplace validation or a `GET` qualifies, while an upload of a plugin or version may already be stored and needs a closer look first.